# Recipe: the ten most-invoked plugins over a period

A top-N ranking from the Claude API's Get Plugin Usage endpoint takes a date range, a metric to sort on, and a page size.

```http
GET /v1/organizations/analytics/plugins?starting_date=2026-03-01&ending_date=2026-04-01&order_by=invocation_count&limit=10
```

`starting_date` turns on range-rollup mode, like the `/skills` endpoint, so each entity gets a single row aggregated over the whole range. The date is inclusive, in UTC, formatted YYYY-MM-DD, and no earlier than 2026-01-01. A request that has `starting_date` leaves out `date`, since only one of the two may be used.

`order_by=invocation_count` selects the metric. No `order` parameter is needed, because the direction defaults to `desc` whenever `order_by` names a metric. Adding `order=asc` reverses it and puts the least-invoked plugins first. To rank by something else, use `install_count` or `distinct_user_count`. The remaining supported value is `plugin_name`, the default sort field, which defaults to `asc`. Any other value returns 400.

To limit the ranking to one surface, add a `product` filter:

```http
GET /v1/organizations/analytics/plugins?starting_date=2026-03-01&ending_date=2026-04-01&filter[]=product:cowork&order_by=invocation_count&limit=10
```

Only `chat_cowork_unified`, `claude_code` and `cowork` have plugin attribution, so those are the possible values, and the filter accepts `chat_cowork_unified` only where Chat and Cowork unified (Cowork's features inside claude.ai chat) is available.

One restriction applies once that filter is present. Sending `order_by=plugin_name`, or sending `order` without `order_by`, returns 400 if the request includes `group_by[]` or filters on `product`, `rbac_group_id` or `user_id`.